A message thread on the Claude API lets later calls send only their new messages, and it holds part of the request fixed. It therefore clashes with any technique that changes a setting partway through a conversation. The clashing changes include a model router, a top-level change of effort or thinking, and an edit to `system` or `tools`. Each latency technique in use should be checked against the thread's field rules and its unsupported features.